Claude in Microsoft Foundry adds exactly one line item to an Azure bill. The item is expressed in Claude Consumption Units (CCUs), the unit in which Anthropic reports this usage to the Azure Marketplace. For cost visibility, Azure Cost Management displays the CCUs as an aggregate. Since a CCU is fixed at $0.01 USD, an aggregate of 12,000 CCUs corresponds to $120 of fees before tax.